**Sorting thirty services into "fine" and "look closer"**

An airline catering company has thirty internal services that call the Claude API. A platform engineer hears that certificates are changing and wonders whether every one of them needs work.

On December 18, 2026, Anthropic announced that the TLS certificates for the Claude API, Claude Console, and claude.ai were changing to P-384 keys, and that most clients need no changes. Two questions find the exceptions:

1. Does the client, or a proxy in front of it, use TLS 1.2 without P-384? The instruction for these was to enable TLS 1.3 (recommended) or P-384 now.
2. Does it pin Anthropic's certificates, accepting only specific ones? Then the pins need checking.

Services that answer no to both can stay as they are for this change. The Claude API will require TLS 1.3 in the future.